**Density of the S&P Global equity research tear sheet**

The equity research tear sheet is described by the S&P Global tear-sheet skill as its densest type, one that should feel noticeably more compressed than the other templates. Body text is 8.5pt (size: 17), smaller than the global 9pt default. Spacing is minimized to 6pt before section headers, instead of the global 12pt, and 2pt after rules. The skill says to prioritize information over whitespace at every turn.